**A briefing for the author of an MCP server that will sit behind a tunnel**

Your MCP server is about to be reached from Claude Enterprise through an MCP tunnel. Requests will arrive through the tunnel stack, whose tunnel client connects to the tunnel and whose proxy connects to your server. Check four things before handing it over.

1. **Be reachable on IPv4.** The proxy has no other way to connect to an MCP server, so an IPv6-only address won't work.

2. **Tell the tunnel operator your address.** The proxy accepts only the RFC 1918 private ranges unless another range has been allowed. An address outside the allowed ranges produces `IP validation failed` in the proxy's log.

3. **Expect every member to sign in.** Auto-connect with Enterprise Managed Auth isn't available through a tunnel. If 200 members use a server that relies on OAuth, each of the 200 goes through sign-in.

4. **Assume that a call may arrive twice.** The connector limits give a tool call up to 240 seconds. Within that window, the tunnel client's connections may close, a routine event that can come at any hour, and a call in progress can fail as a result. The member or Claude then has to send the call again. Consider a tool that spends three minutes provisioning a test environment. It carries more risk than a quick lookup, and a repeated call shouldn't leave two environments behind. Write long-running tools so that calling them more than once is safe.